**On-demand tools with Haiku, Mythos or Fable**

Picking a Haiku model for an agent leaves large tool catalogs within reach, since `claude-haiku-4-5-20251001` and `claude-haiku-5-5` can both search for tools and load only the needed ones. So can the Mythos models `claude-mythos-preview`, `claude-mythos-5`, `claude-mythos-5-1` and `claude-mythos-5-2`, along with the Fable models `claude-fable-5`, `claude-fable-5-1` and `claude-fable-5-2`. All nine appear among the supported models for the tool search tool on Claude Platform.